**Q: Our team spends half a day going through ad creative. Is there any real example of Triple Whale's agents speeding up that kind of review?**

A: There is one in Anthropic's case study on Triple Whale. A customer used Triple Whale's Creative Analysis agent, one of the company's Claude-powered agents, to review 600 marketing assets. The process had taken five hours and dropped to 10 minutes. According to the case study, that freed the customer's team to focus on strategy rather than manual review. The figures describe a single, unnamed customer's experience rather than an average across the brands that use Triple Whale.